**Installing Claude Code on a Mac, a Linux machine or WSL**

One terminal command covers all three environments when someone wants the recommended native install of Claude Code on macOS, on Linux, or within WSL on a Windows computer:

```bash
curl -fsSL https://claude.ai/install.sh | bash
```

It fetches Anthropic's `install.sh` installer and runs it in Bash. A developer on Ubuntu and a developer on macOS type exactly the same line, whereas a person in PowerShell or CMD on native Windows uses another command.